Lucia, a technical writer, is drafting an internal cheat sheet for a plugin her agency just adopted. She has sorted most of its tools into three large families by prefix, and four names remain that belong to none of them.

The plugin is Meko, listed in the Claude marketplace as shared context for teams of AI agents and humans. Its three large families are the memory, conversation and datapack tools. The remaining four tools are:

```
artifact_get
artifact_put
knowledgebase_search
track_token_usage
```

Two of them form a pair, artifact_get and artifact_put. Only one tool names the knowledge base, knowledgebase_search; Meko offers a hosted knowledge base into which users upload documents. The last, track_token_usage, shares its prefix with no other Meko tool. Lucia can list these four under their own heading to complete her sheet.